When a client closes the Server-Sent Events stream answering its `tools/call`, a Model Context Protocol (MCP) server on Streamable HTTP (revision 2026-07-28) knows which call is affected, because no two requests share a response stream. From then on, sending more messages for that call is prohibited (MUST NOT), and halting its work as soon as practical is recommended (SHOULD). The client is not expected to send `notifications/cancelled`. The server is required (MUST) to read the closed stream as cancellation of the request.